A two-person tools team at a bicycle retailer wants an internal page where managers can look up last month's Claude Enterprise projects. One of them has started provisioning a database and a sync worker to hold copies of everything.

For a lookup like this, the database is unnecessary. The default design for a Compliance API integration is direct retrieval: call the API when the page needs the data, and avoid maintaining a parallel copy.

An archive of your own is justified only when data has to outlast its retention period or its deletion. Timing matters in those cases, because the Compliance API can't return content that retention has already removed or that has already been deleted. The export has to run while the content still exists. The team should list which data must survive past those points, export only that, and fetch the rest on demand.